Section 7 (Third-Party Work) of the Anthropic Terraform project's Individual Contributor License Agreement v2.2 permits a contributor to send Anthropic, PBC work that is not their own original creation, provided it is submitted separately from any Contribution. The contributor has to identify the complete details of the work's source and of any license or other restriction they are personally aware of, including but not limited to related patents, trademarks and license agreements. The work must also be conspicuously marked "Submitted on behalf of a third-party: [named here]".